Before changing anything on a veterinary chain's discharge-note agent, an on-call developer needs one answer: does the model's reply reach their server bit by bit, or all at once? Lengthy notes have been failing, and she doesn't want to guess.

On a self-hosted Claude Managed Agents server, two values settle it: the provider and `inference.gateway.streaming`. Replies stream, meaning they arrive in pieces, unless the server uses the `gateway` provider with that setting off. No other configuration disables streaming. The setting is off by default for the `bedrock-invoke` and `vertex-raw-predict` formats, so a server on either format may be non-streaming although nobody changed it.

The answer picks her fix. With streaming, she turns off buffering in the model gateway, the service that model calls pass through. Without streaming, she raises the read timeouts of the gateway and its proxies to match `limits.model_call_timeout` (20 minutes by default).